**Decision guide: which phrases leave a proof and which go in**

Several anti-patterns in the presentation guide of the math-olympiad skill (the file `presentation_prompts.md` in Anthropic's claude-plugins-official repository) can be spotted from wording alone. The guide is written for a presentation agent, a fresh subagent that rewrites a proof after it has been verified correct. These three questions sort the phrases.

**Does the sentence tell how the idea was found?** A line like "First I tried X, which led me to notice Y…" is discovery-order exposition. Remove the story and state Y, because the guide holds that the reader doesn't care how the author got there.

**Does the sentence assert a step in place of giving it?** The guide lists "It is trivial to see that…", "Obviously…" and "A standard argument shows…" under the label proof by intimidation. Its reasoning is that a trivial step needs only one sentence, so the agent should write that sentence.

**Does a long computation run on without saying what it is for?** A page of computation with no marker such as "we are reduced to" or "it suffices to show" has missing signposts. Here the remedy is to add wording. The guide counts the gap as a flaw because the reader shouldn't have to reverse-engineer the proof's strategy.

The skill's LaTeX template has a reminder for the last case inside its proof environment:

```latex
% Display important equations; inline routine ones.
% End a reduction step with: "We are reduced to showing that ..."
```